Because model capabilities change quickly, a setup or an agent that works today has to be reimagined, even when the engineer who built it feels strongly attached to it. Andy Fang gave this as the reason for a lesson that his company has tried to instill in its teams: "it's okay to throw away your idea." The company is DoorDash, where Fang is co-founder and CTO, and he was speaking with Claude Code creator Boris Cherny in Anthropic's Office Hours series.